After an upgrade to version 0.136.0 or later of the Claude API TypeScript SDK, a Zod tool can request streamed input in the same object that holds its name, schema and `run` function. The setting is `eager_input_streaming: true`, accepted as an option of the beta helper `betaZodTool`. Code for earlier `@anthropic-ai/sdk` releases has to place the flag outside the call, by spreading the returned tool: `{ ...betaZodTool({...}), eager_input_streaming: true }`.

```typescript
// @anthropic-ai/sdk 0.136.0 and later
const getWeather = betaZodTool({
  name: "get_weather",
  description: "Get current weather for a location",
  inputSchema: z.object({ location: z.string() }),
  run: async ({ location }) => `72°F and sunny in ${location}`,
  eager_input_streaming: true,
});
```